**I'm about to undo a Claude for M365 store swap on Windows, but the user's Skills menu shows no save, upload or edit option at all. Is the add-in broken?**

That is the expected result when an organization turns off skill authoring. It can do so with `skills.authoring` in `disabled_features`, for example, or on the Enterprise Admin Console's Office Agents page. The **Skills** menu then offers none of **Save to claude.ai**, **Upload skill** or **Edit skill**.

The user therefore can't use those actions to preserve skills before the undo. Keep the folders that you move out of `Default\IndexedDB` during the undo. They hold a copy of the earlier store and the only copy of what the user created during the swap, and you should treat them as a secret.